Registering a Microsoft Entra tenant for Claude API access means giving Anthropic a label, the tenant's v2.0 issuer URL, a JWKS mode and the longest token lifetime to accept:

```json
{
  "name": "azure-prod-tenant",
  "issuer_url": "https://login.microsoftonline.com/<TENANT_ID>/v2.0",
  "jwks": { "type": "discovery" },
  "max_jwt_lifetime_seconds": 86400
}
```

Discovery works because Entra serves an OIDC discovery document at the tenant-specific address. The 24-hour limit accommodates managed identity tokens and also extends how long a leaked one can be exchanged. This record is the federation issuer, and a second tenant requires a second one.